**Where the commercial-legal practice profile gets its content**

Every command in Anthropic's commercial-legal plugin, from the claude-for-legal repository, reads a plain-text configuration written by the plugin's cold-start interview. The skill behind the interview draws a direct consequence: a generic configuration produces generic output, meaning default playbook positions, a default escalation matrix and a default house style. Specific answers, such as the team's real LoL (limitation of liability) cap, its real escalation thresholds and its real one-thing deal-breaker, make the output fit the team. Any answer can be changed later.

The skill limits what may feed that configuration. Claude is told to build a fresh professional profile from two inputs only: what the user types and the documents the user explicitly shares. Personal Claude history, unrelated conversations, the home-directory CLAUDE.md, prior sessions and user memory are excluded. Should something useful appear in the current conversation, such as an earlier mention of the company, Claude is to ask before using it, and nothing personal enters the team practice profile unless the user types it or approves it.

Some answers carry over between legal plugins through a shared file, `~/.claude/plugins/config/claude-for-legal/company-profile.md`. It holds practice setting, company name, industry, what the company sells, size, jurisdictions, regulators, risk appetite and escalation names. When the file is present, the interview reads it, offers a one-line confirmation, and drops the company questions if the user confirms. When it is absent, the interview asks them and writes the file following `references/company-profile-template.md`, which lets the other legal plugins skip them. Playbook positions, review framework, house style and supervision model are among the questions that remain with each plugin.